Threshold compaction (beta, `compact_20260112` edit) can produce more than one `compaction` summary block over a Claude API conversation, and a subsequent one is your chance to drop history held for an async tool call. The block must meet two conditions: it contains a summary, and no call was running at it. You may then remove all messages that come before it. Be aware of the side effect: any `tool_addition` or `tool_removal` block inside the removed messages is undone.